**`claude_code.tool_decision` in a `-p` run with nobody to ask**

`claude_code.tool_decision` is the OpenTelemetry event Claude Code emits for each tool permission decision. In a non-interactive `-p` run started without `--permission-prompt-tool`, Claude Code can deny a call after repeated blocks from the auto mode classifier because nobody is available to answer a prompt. The event for that denial reports these values:

```json
{
  "event.name": "tool_decision",
  "decision": "reject",
  "source": "config"
}
```

The `classifier_verdict` attribute, which otherwise holds the classifier's verdict on v2.1.301 or later, is absent from this event.